A two-lawyer legal team at a furniture distributor had tried template checklists for contract review, and the checklists kept flagging terms that the company accepts every week. The general counsel wanted help that would judge contracts by her team's own standards.

The Commercial Counsel plugin (`commercial-legal`) in Anthropic's claude-for-legal GitHub repository is designed around that need. It covers in-house commercial contracts workflows: vendor agreement review, NDA triage, SaaS subscription review, renewal tracking, escalation routing and business-stakeholder summaries. The plugin is built around a team practice profile, a written account of how the team works. A cold-start interview, the conversation that the plugin holds on first use, writes that profile, so the plugin learns the team's own playbook and does not apply a generic one. She would start the interview with:

```
/commercial-legal:cold-start-interview
```